**Q: I configured several rows in `modelPicker`. In Claude Code's `/model` list, one is missing and another is gray and sitting at the bottom. Why?**

Claude Code checks every `modelPicker` row against the session before showing the picker.

- **Missing row:** it was dropped. Claude Code drops a row it can't serve, such as a retired model or one your organization has no access to. It also drops a row it can't parse, while keeping the rest.
- **Gray row:** you can't select it yet. The picker shows the reason and moves the row to the bottom, regardless of the order you wrote.

If no row survives these checks, Claude Code keeps its built-in lineup, filtered by the `availableModels` allowlist as usual. The setting requires v2.1.242 or later.